Two engineers at a game studio work in the same Claude API workspace. One has uploaded instructions that teach Claude the studio's quest-dialogue format. The other, who builds a localization tool, asks for the files so she can upload a copy under her own name.

No second upload is needed. The instructions are a custom Agent Skill, a user-made package that Claude loads when relevant, and on the Claude API the sharing scope is workspace-wide. All workspace members can access uploaded Skills.

She uses the existing one by listing its `type` and `skill_id` in `container.skills` of her Messages API request, and by including the code execution tool, whose container Skills run in. The same scope matters to the uploader: a half-finished draft placed in that workspace is accessible to every member, not just to him.